**Sessions that outlive the chat they descend from**

Consider a chat in the unified Claude experience that continued in a session in the cloud, call it A, and suppose A then started a second session, B. Removing the chat through the Claude Compliance API erases A, because A was started for the chat. B survives, because it was started by a session. A Claude Enterprise organization shouldn't assume that the whole chain is cleared by this permanent operation, which is the Delete chat endpoint.